The top-level `type` field identifies which of three events an Inference hooks request (Claude Enterprise only) represents. `"prompt"` is sent once per governed inference request, before inference starts. `"tool_call"` is sent when a model response contains tool calls, before any of them runs, provided the organization has **Validate tool calls** on. `"file"` is sent for a file that a file check covers, before the file is stored, provided **Check files** is on.